**`${CLAUDE_PLUGIN_ROOT}` in hook commands**

`${CLAUDE_PLUGIN_ROOT}` is the environment variable that holds a Claude Code plugin's directory, and it is available to command hooks, the hooks that execute bash commands. The hook-development skill in Anthropic's plugin-dev toolkit advises always using it in hook commands for portability.

```json
{
  "type": "command",
  "command": "bash ${CLAUDE_PLUGIN_ROOT}/scripts/validate.sh"
}
```

Here the path to `scripts/validate.sh` is built from the plugin directory.